**What do I need to watch when assembling the conversation history for Claude Sonnet 5.6?**

Two rules apply to the `messages` array (`Messages` in the C# and Go SDKs), and breaking either one can return a 400 error from the Messages API.

The first concerns the end of the array. It must not be a prefilled assistant turn, meaning an opening that you wrote for the model's reply.

The second concerns earlier turns. When you send Claude Sonnet 5.6's thinking blocks back in a later request, everything that comes before those blocks must be unchanged. If your application rewords or trims an earlier turn that sits ahead of a thinking block it returns, the request can fail.